# Checklist: replacing `unrestricted` networking with `limited`

Use this list when an agent in Claude Managed Agents (beta) moves from an `unrestricted` cloud environment to a `limited` one, where the sandbox reaches only `allowed_hosts` and whatever two optional flags add.

**1. Write down every host the agent contacts.**

**2. Mark the hosts that `allow_package_managers: true` would cover.** Anthropic maintains this list and can change it.

- Python: `pypi.org`, `files.pythonhosted.org`
- Node.js: `registry.npmjs.org`, `registry.yarnpkg.com`, `nodejs.org`
- Go: `proxy.golang.org`, `sum.golang.org`
- Rust: `crates.io`, `index.crates.io`, `static.crates.io`, `static.rust-lang.org`
- Java: `repo1.maven.org`, `repo.maven.apache.org`, `services.gradle.org`, `plugins.gradle.org`, `plugins-artifacts.gradle.org`
- Ruby: `rubygems.org`, `index.rubygems.org`
- PHP: `packagist.org`, `repo.packagist.org`
- Ubuntu apt: `archive.ubuntu.com`, `security.ubuntu.com`, `ppa.launchpad.net`
- Containers: `ghcr.io`, `registry-1.docker.io`, `auth.docker.io`, `production.cloudflare.docker.com`, `download.docker.com`
- Code hosts: `gitlab.com`, `bitbucket.org`, `github.com`, `api.github.com`, `codeload.github.com`, `raw.githubusercontent.com`, `objects.githubusercontent.com`, `release-assets.githubusercontent.com`

Opening a code or container host also permits uploads to it, such as `git push`, because access is granted by host. With untrusted input, a successful prompt injection could copy files out that way.

**3. Collect the MCP server hosts.** Include servers declared by the agent and by any agent it can delegate to. `allow_mcp_servers` starts as `false`, and in that state an MCP host missing from `allowed_hosts` makes session creation return a 400 error.

**4. Choose how to admit them.** List each host, or set the flag to `true` to allow the MCP endpoints configured on the agent. SDK spellings are `allowMcpServers` (Java), `allowMCPServers` (PHP), `AllowMcpServers` (C#) and `AllowMCPServers` (Go).

**5. Create the environment.** This Python SDK call takes the flag route:

```python
environment = client.beta.environments.create(
    name="locked-down-build",
    config={
        "type": "cloud",
        "networking": {
            "type": "limited",
            "allowed_hosts": ["api.example.com"],
            "allow_mcp_servers": True,
            "allow_package_managers": True,
        },
    },
)
```